**Q: Users stare at an empty chat while my agent's scripts run for minutes. How do I get it to say something about where things stand?**

Ask for it. In a Claude Managed Agents (beta) session with async tools, text that the agent writes in the same response as a script or a wait might have no `agent.message` event. That includes a reply to a user's message, which might never reach you if the agent starts a script or a wait in that response. To make a report more likely while scripts are open, send a `user.message` that asks for one, such as "Report your progress so far." This raises the odds but doesn't guarantee a report.